Memory in Claude Tag, Claude working inside a team's Slack, consists of notes at two scopes. Claude keeps notes for each channel. It also saves workspace notes from public channels, and those workspace notes are read in every channel in the workspace. A workspace note saved from a public channel is therefore not confined to the channel it came from.